**Q: We authenticate with Workload Identity Federation, and my custom `Authorization` value in `extraHeaders` seems to be ignored. I thought that option beat the PHP SDK's defaults?**

Usually it does, but you have hit an exception. In the Anthropic PHP SDK, `extraHeaders` adds headers to a request and replaces a matching header, even one that the SDK sets by default:

```php
use Anthropic\RequestOptions;

$options = RequestOptions::with(extraHeaders: ['my-header' => 'value']);
```

Some headers don't follow that rule. `Authorization` is one example: when the client gets its token from a CLI sign-in or from Workload Identity Federation, the SDK sets that header itself. Your setup uses Workload Identity Federation, so the behavior you see is expected and `extraHeaders` is not the way to control it.